**Q: How can I find out how many Jira Cloud issues match a query, and is there any API help for checking or composing the query itself?**

For the count, send `{"jql": "..."}` to `POST /rest/api/3/search/approximate-count`. It gives a fast approximate figure as `{"count"}`, which is useful because `/rest/api/3/search/jql` returns no total.

JQL is Jira's issue query language, and the `jira-api` skill's endpoint reference in Anthropic's anthropics/claude-tag-plugins repository lists three helpers for it. `POST /rest/api/3/jql/parse` with the body `{"queries":["..."]}` validates queries and shows their parsed structure. `GET /rest/api/3/jql/autocompletedata` lists JQL fields, functions and reserved words for autocomplete. `GET /rest/api/3/jql/autocompletedata/suggestions` suggests field values and takes the parameters `fieldName` and `fieldValue`.